"Our number is eight points off theirs, so something must be broken," says a message in the chat of a team building a network-configuration agent. They ran a set of command-line tasks once and compared the outcome with a published figure.

A gap of that size can be noise. In Anthropic's Terminal-Bench 3 measurements on Claude Managed Agents, single runs swing by 5 to 11 points. The reported score for a model is a raw pass rate across 148 attempts, which is 74 tasks run twice.

The version and setup must also match. Those runs, from August 27 to 28, 2026, used Terminal-Bench version 3.0 at `high` effort. They are not comparable with the public Terminal-Bench leaderboard. Nor are they comparable with the Terminal-Bench 4.0 results in the Claude Opus 5.5 system card, which came from Claude Code at `max` effort.